The move page at claude.ai/move-claude-science can also add Claude Science app work from another account or organization that was used on the same computer. Limits apply. Some organizations' work can't be added to another, and a user may be unable to add work from a Team or Enterprise organization they've left or use with a different login. The copy follows the settings of the account or organization it's added to, so the user must make sure they're allowed to move it.